Marcus reviews open-source contributions and wants hooks switched off in every repository he opens, whatever the repository's shared configuration says. His workaround has been to edit each clone's `.claude/settings.json` and remember not to commit the edit.

His own user settings can do this job. Claude Code 2.1.353 (December 18, 2026) changed the precedence of three settings: `disableAllHooks`, `disableSkillShellExecution` and `"skipWebFetchPreflight": false`. When these are in user settings, they win over a project's `.claude/settings.json`. Marcus can put `disableAllHooks` in his user settings once and leave the project file alone.

One exception matters. The three settings do not win over `settings.local.json`. If hooks still run in some clone, he should check whether that file sets something different. For `skipWebFetchPreflight`, the change was stated for the value `false`.